**Compose Multi-Agent Systems with Skills and MCP**

"Compose Multi-Agent Systems with Skills and MCP" is one of Anthropic's Code with Claude workshops, found in `agent-decomposition/` of the GitHub repository `anthropics/cwc-workshops`. It takes an inventory agent whose prompt runs to 400 lines and decomposes it into skills, code execution and `callable_agents` on Claude Managed Agents. Evals (evaluation tests) verify each step of the decomposition. MCP in the title stands for Model Context Protocol.